**Our inspecting proxy caps WebSocket messages at 64 KiB. Does that clash with a Claude Enterprise MCP tunnel?**

It does. When a forward proxy inspects the tunnel client's WebSocket traffic to `elm.relay.anthropic.com` and `maple.relay.anthropic.com`, it must allow binary messages of up to 128 KiB, twice your current cap. Raise the setting for those two hostnames.

While you're in that configuration, check timing too. The proxy must forward each binary message, each ping, and each pong with no added delay, so any feature that holds messages before passing them on should be off for this traffic. These requirements belong to the choice of inspecting all connections. The alternative is to exempt the two hostnames from interception for the tunnel stack's egress addresses only.